**Why Claude Agent SDK cost estimates can differ from the bill**

A reported cost that disagrees with an invoice has three possible causes in the Claude Agent SDK. Prices may have changed, the model in use may be unknown to the installed version of the SDK, or a billing rule may apply that client code has no way to model. The root is that the SDK does the arithmetic itself, on the client, with prices packaged when the SDK was built; the exception is when a `modelPricing` table is in effect. The fields produced this way are `total_cost_usd` and `costUSD`.